The Buffer plugin gives Claude three ways to time a social media post: add it to the user's queue in Buffer, set a specific publishing time, or publish right away. Scheduled posts publish automatically by default. A user who wants to review content first should ask Claude to save the posts as drafts, and then nothing publishes until that user approves it in Buffer.